Python code that should send its Claude API requests on version `2026-10-21` gets there through a package upgrade, because the SDK's major version fixes the API version. The release to install is 2.0.0 of the `anthropic` package, the earliest Python SDK version on `2026-10-21`. For Amazon Bedrock traffic, this suits only Claude 4.7 and later models, since Bedrock offers `2026-10-21` for those alone.